An engineer on a freight-quoting tool has just turned on tracing for its Claude requests. His dashboard shows durations, statuses and token counts, and even the names of his tools, yet no prompt or reply appears anywhere. He starts hunting for a broken exporter.

Nothing is broken. OpenTelemetry tracing for the Claude API defaults to the content mode called Metadata only, written `metadata_only` in the Anthropic SDK. A content mode sets whether spans, the recorded steps of a trace, carry model prompts and responses, and this one leaves them out.

Metadata only spans do hold identifiers, timing, status and token counts. They also hold text that the developer chose: the names and descriptions of agents and tools, and the names of MCP servers. To read prompts and responses as well, he would switch the SDK client or the destination to Full content.